**Questions and answers on the LSEG Financial Analytics Plugin**

These answers concern the partner-built LSEG plugin in Anthropic's anthropics/financial-services repository, in which slash commands run workflows and skills provide domain knowledge.

**Does the plugin handle equities?**
Yes. `/research-equity` produces a research snapshot that combines consensus estimates, fundamentals and price performance. Interpreting IBES consensus, fundamental analysis and valuation metrics are the topics of the `equity-research` skill.

**Which command builds a dashboard?**
`/macro-rates` builds a macro and rates dashboard from economic indicators, yield curves and swap spreads. The `macro-rates-monitor` skill addresses macro indicators, yield curve shapes, real rates and financial conditions.

**How are currency carry trades evaluated?**
With `/analyze-fx-carry`, which brings together spot, forwards, the vol (volatility) surface and historical context. The `fx-carry-trade` skill includes carry mechanics, carry-to-vol ratios, and carry dynamics for G10 and EM (emerging market) currencies.

**Is there a workflow for bond futures?**
`/analyze-bond-basis` analyzes the bond futures basis, identifying the CTD (cheapest-to-deliver bond) and giving the implied repo rate. CTD mechanics, basis calculation, implied repo and delivery options make up the `bond-futures-basis` skill.

**Where do estimates, price history and fixed income reference data come from?**
The plugin connects to the LFA MCP Server. Its Quantitative Analytics domain has analyst estimates, company fundamentals, equity prices and macro data. Historical pricing summaries come under Time Series, and YieldBook covers fixed income reference data, cashflows, scenarios and risk analytics.